**Q: My C# tool calls a weather service over HTTP. When that call fails, I'd like Claude to get a clean message of my choosing, and I want a log line too. How?**

With the beta tool runner in the Claude API's C# SDK (the helper that runs the tool-call loop for you), handle this in the `Run` delegate of your `BetaRunnableTool`. Catch the failure and throw `BetaToolError` with your wording. The runner turns it into a `tool_result` carrying `is_error: true` and the content you supplied.

```csharp
Run = async (toolUse, cancellationToken) =>
{
    try
    {
        return await CallExternalWeatherService(
            toolUse.Input["location"].GetString()!,
            cancellationToken
        );
    }
    catch (HttpRequestException ex)
    {
        // Log the failure here.
        throw new BetaToolError($"Weather service unavailable: {ex.Message}");
    }
},
```

Logging belongs in that same catch block, since it executes before Claude sees the error and the C# runner has no hook for inspecting the result afterward.